A platform engineer at a textbook publisher keeps an internal catalog of the services that product teams call. Each entry records an endpoint and its data handling status. A team that generates chapter summaries in bulk overnight has asked to be added, and the HIPAA column is still blank.

The summaries run through Claude's Message Batches API, which takes many Messages API requests at once and processes them asynchronously at 50 percent of standard prices. Its endpoint is `/v1/messages/batches`, and its HIPAA status is "Not eligible."

The engineer should enter exactly that, so other teams reading the catalog do not assume that batches carry HIPAA eligibility. The neighboring fields can be filled in too: zero data retention is also "Not eligible," and request and response data is stored for up to 29 days after batch creation.